**Tools and skills as a home for large reference documents**

A tool or skill can hold a large reference document that would otherwise be included in every Claude API prompt, letting the model go and get what it needs. This cuts input cost. The move should be skipped when each call needs most of the document rather than one section. It is also a poor fit when the eval shows misses on cases that hinge on rules the model has to go looking for.